**Code review: a Python summarizer for Smart Reports activities**

This Python function turns entries from the `data` array of the Compliance API's `GET /v1/compliance/activities` into text. Smart Reports are aggregate analyses of an organization's usage.

```python
def summarize(a):
    t = a.get("type")
    if t == "claude_insights_report_sharing_updated":
        return f"{a['report_id']} now shared with {a['added_account_ids']}"
    if t == "claude_insights_report_template_updated":
        return f"{a['template_id']} moved to version {a['version'] + 1}"
    if t == "claude_insights_report_viewed":
        return f"{a['report_id']} viewed with member attribution"
```

**Sharing branch.** `added_account_ids` is optional, so direct indexing can raise a `KeyError`. It also lists only the members granted access by this change, which makes "now shared with" misleading. The matching optional field `removed_account_ids`, for members who lost access, is ignored. Both hold IDs like "user_01HX...". The branch also drops the required boolean `attributed_view_allowed`, which says whether share recipients may, after the change, open the rendering that attributes findings to individual members.

**Template branch.** Remove the `+ 1`. When an organization admin saves changes to a template, the required `version` is already the number after that save. The first save is version 1 and each later save adds one.

**View branch.** The label is wrong. This activity covers viewing or downloading the default rendering, where no member is identified, and attributed views are recorded separately. Include the optional `admission_arm`: `"admin"`, `"delegate"` (a member allowed to run reports on a limited scope), `"share_recipient"` or `"unspecified"`.

```python
def summarize(a):
    t = a.get("type")
    if t == "claude_insights_report_sharing_updated":
        return (f"{a['report_id']}: added {a.get('added_account_ids', [])}, "
                f"removed {a.get('removed_account_ids', [])}, "
                f"attributed view allowed: {a['attributed_view_allowed']}")
    if t == "claude_insights_report_template_updated":
        return f"{a['template_id']} is at version {a['version']}"
    if t == "claude_insights_report_viewed":
        return f"{a['report_id']} default rendering, arm {a.get('admission_arm')}"
```